**Project ID**, `project_id`, and `id` are the three places where claude.ai project IDs appear, one for each source that can supply IDs to the beta project tag endpoints. **Project ID** is a column in the **Export CSV** file from the spend by project or tag page under **Organization settings**, present when you group by project. `project_id` is the field in the Claude Enterprise Analytics API. `id` is the field returned by List projects in the Compliance API.